Plan a follow-up when you cut off a subagent that the primary thread's agent is waiting for in a Claude Managed Agents (beta) session. The waiting agent needs something to reach it before it takes another turn: another thread's report will do, and so will a `user.message` that your client sends. The reason is that a child thread stopped by `user.interrupt` does not deliver its usual end-of-turn report to the primary thread's agent.